**Q: Why does the product-legal plugin interview me about my company before it will assess anything?**

The cold-start-interview skill, the setup interview for the product-legal plugin in Anthropic's GitHub repository anthropics/claude-for-legal, answers this in its opening words. It has Claude tell you that product counsel "is the practice where legal is closest to the company" and that "it changes the most from place to place." The opening then states the consequence: "I need to learn what 'risky' means here before I can tell you whether something is risky." The skill's reasoning is that risk in product law is company-specific. It notes that a launch blocker at a fintech can be an FYI at an ad-tech company, so the interview learns your company's definition of risk first.